Nadia, a product manager, notices that her company's recipe widget has different framing and styling in two Model Context Protocol (MCP) hosts. Separately, a third-party weather app built on the same extension crashes for her. She considers reporting both to the MCP Apps Working Group.

Neither is that group's call. MCP Apps is the official extension for interactive user interfaces over MCP, and under it each host controls its own user experience and visual design. What the working group standardizes is the interoperability and security contract between apps and hosts. Individual apps built on the extension stay the responsibility of whoever wrote them. Nadia should raise the look-and-feel difference with the hosts concerned and report the crash to the weather app's author. A gap in the interoperability or security contract would be the working group's business.